Picture an agent that needs to run a bash command on a server you own. Claude, running at Anthropic, picks the tool call. A process on your infrastructure performs it and sends the output back, and the same process handles file tools and can provide custom ones. Claude Managed Agents (beta) calls that process a worker, and the arrangement a self-hosted sandbox.